**The cutoff between `adaptive` and `enabled` thinking in the Claude API**

*I keep finding two styles of `thinking` in Claude code samples, one with a number in it and one without. How do I know which one my model wants?*

The model's generation decides. Opus 4.6 and later, Sonnet 4.6 and later, Fable, and Mythos 5/5.1/5.2 take the form with no number, called adaptive thinking. Models older than those take the form with an explicit token budget, where `N` is a number of tokens that you choose.

```python
# Opus 4.6+, Sonnet 4.6+, Fable, Mythos 5/5.1/5.2
thinking={"type": "adaptive"}

# older models
thinking={"type": "enabled", "budget_tokens": N}
```

Copying the budget sample to the newest models can break the call: Claude Opus 5.5, Claude Opus 5.6 and Claude Sonnet 5.6 answer `budget_tokens` with a 400 error, and they reject `disabled` the same way.